**Q: I assume Black Duck Security Scanner only checks whole projects and does all of it locally on my machine. Right?**

No on both counts. Black Duck Security Scanner, the Claude marketplace plugin for vulnerability scanning via Black Duck Signal, works at three scopes: git changes, individual files, or full projects. You might scan only what changed in git, a single file that you want checked, or the entire project.

The processing isn't kept local either. The plugin's listing carries this note: "scanned source content is transmitted to Black Duck's remote analysis endpoint for processing." Source content that you include in a scan therefore goes to Black Duck, which is worth knowing before you choose what to scan.